A math-proof run in Claude Code that has stopped, whether through an error, a closed terminal, a usage limit or Ctrl-C, can be resumed. The README of Anthropic's plugin says to give the same `/math-proof:…` line again in the same directory, not a free-form message. Doing so reloads the skill's instructions and permissions, and the run continues from its folder with the settings it started with.